**Q: `reload cert failed` in the `mcp-proxy` log after I updated my own server certificate on a Claude Enterprise MCP tunnel. Which cert is live now?**

If no reload follows that message, the proxy is still serving the old certificate. Correct the files you wrote. Success shows as `TLS certificate reloaded`, which appears within 2 minutes of writing them.

Two other cases can leave that success line missing with no failure logged:

- **Docker Compose, files replaced with `mv` or `install`:** create both containers again, and they start with the new files. Use `cp` for later renewals, since the proxy doesn't see files replaced the other way.
- **Any other setup:** the proxy didn't see the files, so check that you wrote them to this install.